**Half our jobs still run on Claude Fable 5 and the new ones use Claude Fable 5.2. Are they competing for capacity?**

No. On the Claude API, Claude Fable 5.2 has a rate limit set of its own, and Claude Fable 5 shares a second set with Claude Fable 5.1. The figures match across the two sets. Start allows 4,000 requests, 500,000 input tokens and 100,000 output tokens per minute. Build allows 10,000 requests, 1,500,000 input tokens and 300,000 output tokens. Scale allows 13,000 requests, 4,000,000 input tokens and 800,000 output tokens.

Competition would arise between Fable 5 and Fable 5.1 jobs. Claude Mythos 5.2, Mythos 5.1 and Mythos 5 aren't covered by either Fable set; those three share their own limits.